Delight.ai is a software startup in North America that builds AI agents for customer support. Its agents run on top of Sendbird's messaging, voice, and video infrastructure, which handles 7 billion monthly conversations for enterprise companies. According to Anthropic's Claude Code case study on the company, which lists AWS as partner, Delight.ai uses Claude as its primary model. Its AI concierge resolves complex, high-stakes interactions in retail, travel, B2B SaaS, and marketplaces that previously needed escalation to a human.